**Q: Does Anthropic have anything that helps keep CLAUDE.md files in good shape? Mine keep going stale.**

Yes. The CLAUDE.md Management Plugin provides tools to maintain and improve CLAUDE.md files. It lives at `plugins/claude-md-management` in Anthropic's `claude-plugins-official` GitHub repository, which hosts the marketplace of that name for Claude Code. The repository's `/plugins` folder holds the plugins that Anthropic develops and maintains itself.

The plugin covers three jobs: auditing the quality of CLAUDE.md files, capturing learnings from a session, and keeping project memory current. Auditing is handled by a skill called `claude-md-improver`, while a command, `/revise-claude-md`, captures session learnings.